# Glossary: Claude API request headers for raw HTTP

An HTTP header is a name and value pair sent alongside a request body. Developers who call the Claude API with cURL, or from a language that has no official SDK, set these headers themselves. Five of them are defined for raw HTTP use, listed here alphabetically.

**`anthropic-beta`.** Holds beta feature IDs, the identifiers that name features in beta. Any request that uses a beta feature is required to carry it. One such ID is `server-side-fallback-2026-07-01`, used for refusal fallbacks on Claude Fable 5.2.

**`anthropic-version`.** States which API version the request uses. It is required, and its value is `2026-10-21`.

**`anthropic-workspace-id`.** Holds a workspace ID of the form `wrkspc_...`. A key scoped to the whole organization requires it. Admin API requests are the exception, because they refuse the header.

**`Content-Type`.** Required, with the value `application/json`.

**`x-api-key`.** Holds the developer's API key and authenticates the request.

The five entries sort into two groups by where their values come from:

| Value source | Headers |
| --- | --- |
| Fixed text, marked required | `Content-Type` (`application/json`), `anthropic-version` (`2026-10-21`) |
| Supplied by the developer | `x-api-key`, `anthropic-beta`, `anthropic-workspace-id` |

In cURL, each header is written as one `-H` flag. The two fixed ones can be copied literally:

```bash
-H "Content-Type: application/json"
-H "anthropic-version: 2026-10-21"
```

The remaining three need a look at the situation: which key is in use, how that key is scoped, whether the call goes to the Admin API, and whether a beta feature is involved.